**Can I keep my Bedrock bearer token out of my code and still use the Anthropic SDK?** *Our containers get their configuration from environment variables, and I'd like Claude calls to work the same way.*

Yes. Put the token in `AWS_BEARER_TOKEN_BEDROCK`. The Anthropic SDK reads that variable when it resolves credentials from the environment, so Claude on Amazon Bedrock authenticates with the bearer token instead of AWS credentials.

```bash
export AWS_BEARER_TOKEN_BEDROCK="your-bearer-token"
```

The `ant` CLI picks up the same variable. The other supported route is handing the token straight to the SDK client, for example as `api_key` on Python's `AnthropicBedrock` or as `apiKey` on the TypeScript `AnthropicBedrock` client.